**Q: What does "data handling" mean for the MCP Financial Services IG? Got an example?**

The Financial Services Interest Group (FSIG) of the Model Context Protocol (MCP) community uses data handling to mean examining what information a client needs when a tool result contains data subject to usage or redistribution restrictions. Its illustrative question involves a mixed result: when a result combines licensed market data with a public filing, can the client tell which data the restriction applies to? This is an example discussion question and is not a predefined deliverable. Legal interpretation and commercial terms are out of scope for FSIG, so the discussion concerns the information the client needs.